Some mistakes in setting up a Claude Managed Agents (beta) session cannot be repaired by a later update. Forgetting the cost cap is one: a session created without it can never be given one afterward. Leaving out the vaults, which hold credentials, is another, because an update that tries to supply them is rejected. The two fields involved are `budget` and `vault_ids`, and the request where they belong is CreateSession, `POST /v1/sessions`.